An agent begins its task in Claude Managed Agents (beta) once its session, the agent's instance in an environment, receives a user event. Before that, the session has to exist, which makes creation step one and the user event step two. In the Python SDK, step one alone looks like `session = client.beta.sessions.create(agent=agent.id, environment_id=environment.id)`, using an existing agent and environment. Adding a non-empty `initial_events` list to that call would collapse both steps into one request. Amazon Bedrock has its own documentation because most such samples change there.